**`--json probe.json` and `--mode error` replays**

`--json probe.json` appears in the measuring run of `drop_block_probe.py`, the Python script that tests preserved thinking on Claude API models such as Claude Sonnet 5.5. That run replays a directory holding one conversation per file in `drop_block` mode, where thinking blocks that no longer match their conversation are removed. `--mode error` sets `prefix_mismatch_behavior` to "error" instead, which is useful for reading the 400 text.

```text
python3 shared/preserved-thinking-migration/drop_block_probe.py captures/ --yes --json probe.json
python3 shared/preserved-thinking-migration/drop_block_probe.py captures/ --yes --mode error
```